The same prompt can produce different token totals on different Claude models, because not all of them share a tokenizer. A count taken for Claude Opus 4.6, for instance, doesn't describe what Claude Fable 5.2 will see. To get a number that matches production, name the model you plan to use in the counting request. The `model` parameter of the token counting endpoint (`messages/count_tokens`) controls which tokenizer does the counting, so a prompt headed for Claude Fable 5.2 is counted with `"claude-fable-5-2"`.